**Q: My manager wants to run our research agents in parallel so that answers come back faster than they do from our single agent. That's the main point of parallelizing, isn't it?**

Not according to Anthropic. Its January 23, 2026 article "Building multi-agent systems: When and how to use them" states: "The primary benefit of parallelization is thoroughness, not speed." Parallel agents can cover more of a large information space, or more angles of a complex question, than one agent working within its context limits.

On timing, the comparison matters. Running the agents in parallel is quicker than doing all of that same work sequentially. Against a single-agent system, though, a multi-agent system often takes longer overall, because total computation rises. The trade is higher token usage and often a longer run in exchange for more comprehensive results.